**Checking which plugins are installed and which are available**

To compare installed plugins with the ones administrators offer, a Claude for Government user on Claude Desktop 19.9903.0 or later needs one screen. Installed packages sit in the upper list, titled **Your plugins**, and administrator-provided ones fill the list beneath it. If a list isn't fully visible, the **Show all** control beside it reveals every entry. The screen is reached through **Plugins** in the sidebar. Older releases place the administrators' list behind **Discover**.